Grace writes curriculum for a school district that provides staff with a chatbot from a different company. She found an Anthropic course for teachers and hesitates on two counts: she doesn't stand in front of a class, and she doesn't use Claude.

Neither point rules her out of "AI Fluency for educators," the Claude Academy course she found. It recommends two things. The first is active teaching or curriculum development responsibilities, and Grace's curriculum work meets that. The second is access to an AI chat tool for hands-on practice. The examples in the course use Claude.ai, but any chatbot will work, so she can follow the examples as shown and do her own practice in the tool her district already provides.